Staff at a hotel group ask Claude about room inventory through a connector in Claude Enterprise, and the inventory MCP server is reached through an MCP tunnel. Nobody can finish signing in. The group's identity provider, which acts as the OAuth authorization server for that MCP server, answers only inside the company network.

When only your network can reach the authorization server, members can't sign in from Claude. The fix is to send Claude's calls to the authorization server through the tunnel as well, alongside the traffic to the MCP server.

A sister brand that uses a different identity provider may not need any of this. The setup can be skipped when three things are all true: the authorization server is public, it publishes public endpoint URLs, and it has no source-IP allowlist that blocks Anthropic.